**Q: Is there somewhere I can see what Anthropic changed in its Privacy Policy over time? I'd also like to read the older wording.**

Yes to both. The Anthropic Privacy Center has an article titled "Updates to our Privacy Policy", where Anthropic keeps a running summary of changes, grouped by effective date. Its entries include December 17, 2024; February 19, May 1, September 28 and October 8, 2025; and January 12, 2026. Those entries are summaries. To read the earlier text itself, open the Privacy Policy page and use the Previous Version link at the top, which shows the version that came before the current one.